CREparser Deal Review runs what its Claude marketplace listing calls consent sweeps. A consent sweep works across a portfolio and identifies which leases need the landlord's consent for one of three kinds of events: an asset sale, a merger or a change of control. The connector offers this alongside its reviews of individual commercial real estate documents.